**Per-agent configuration in threads (Claude Managed Agents, beta)**

Every agent in a Claude Managed Agents multiagent session is given a thread, an event stream whose context is isolated from the other agents. Six things belong to the thread: its conversation history, model, system prompt, tools, MCP servers and skills. The settings come from the config of the agent running in that thread. A subagent defined as a separate agent therefore uses its own model and tool list, even though it shares the container and filesystem with the coordinator that called it.